**Seeing the most recent changes in a memory store**

To find what changed last in a Claude Managed Agents (beta) memory store, read the top of its version list, because the latest snapshots come before older ones. Each entry is a memory version, an immutable record with a `memver_...` ID, captured when a stored text document was mutated. The request below produces that newest-first list, and the operation is named ListMemoryVersions.

```
GET /v1/memory_stores/{memory_store_id}/memory_versions
```